**`keep-names.sh` needs the old containers**

`keep-names.sh` reads the old containers of a self-hosted Claude Managed Agents stack to record database and volume names in `.env`. To rerun it during a Docker Compose upgrade, use a terminal set up as for preparing the new release, go to the old Compose directory, and run:

```bash
docker compose up -d
sh "<new-directory>/keep-names.sh" && cp .env "<new-directory>/"
```

`<new-directory>` is the new Compose directory's full path. If the script failed or didn't run the first time, also run `cp compose.config.yaml "<new-directory>/"`. Without that file, the server starts with default settings and no warning.